`**kwargs` in the signature `send(self, user_message: str, **kwargs) -> str` collects extra keyword arguments from the caller. The method belongs to `ConversationManager`, a class you define for multi-turn Claude chat with the Anthropic Python SDK. It forwards those arguments to `client.messages.create`. If the caller supplies no `max_tokens`, the request goes out with 16000.

```python
def send(self, user_message: str, **kwargs) -> str:
    self.messages.append({"role": "user", "content": user_message})

    response = self.client.messages.create(
        model=self.model,
        max_tokens=kwargs.get("max_tokens", 16000),
        system=self.system,
        messages=self.messages,
        **kwargs
    )
```